`resp.ToParam()` and `anthropic.StopReasonToolUse` handle two jobs after every request in a manual Anthropic Go SDK tool loop. The method converts the `Message` response into a `MessageParam` so that it can join the history, and it is called before tool calls are processed. The constant is compared with `resp.StopReason` to check for termination. A `pause_turn` stop is handled separately, before this check, by re-sending.

```go
messages = append(messages, resp.ToParam())
// ...handle anthropic.StopReasonPauseTurn here...
if resp.StopReason != anthropic.StopReasonToolUse {
    break
}
```